**Thinking blocks from Claude Haiku 5.5**

Claude Haiku 5.5 (`claude-haiku-5-5`) may place a thinking block ahead of the text or `tool_use` block in a Claude Messages API response. Both sentiment examples run with `tool_choice={"type": "auto"}` in the Claude Cookbook "Tool choice" notebook began with a `ThinkingBlock`. Code should therefore read content blocks by type and not by position, as in this Anthropic Python SDK loop:

```python
for block in response.content:
    if block.type == "text":
        print(block.text)
    elif block.type == "tool_use":
        print(block.name, block.input)
```